Sellers who want to research companies, prepare for calls, review their pipeline or draft CRM updates gained a plugin for those four tasks in December 2026. Anthropic introduced it on Dec 15, 2026 in the article "Bringing Salesforce into Claude", and the name of the plugin is Salesforce in Claude.